For chain-of-thought verification, Claude's thinking feature is used with this setting:

```
display: "summarized"
```

When an answer looks wrong, the developer reviews the summarized reasoning found in the `thinking` blocks. Faulty logic or mistaken assumptions can come to light there. The method is one of the advanced techniques for handling hallucinations, the factually incorrect or context-inconsistent text a model sometimes generates, and like the others it reduces them without removing them entirely.